**Q: New to Claude Managed Agents. A teammate said our agent is set to "fast" and I need to undo that before it moves to Claude Opus 5.6. Where does the setting live?**

Look inside the agent's `model` object. In Claude Managed Agents, `speed` is set there, and the value `"fast"` requests fast mode. Remove `speed` from that object, and the agent runs Claude Opus 5.6 at standard speed.

In the C# and Go SDKs, both names are capitalized: the object is `Model` and the field is `Speed`.

Your teammate's request makes sense if fast mode isn't available for your Claude Opus 5.6 requests, because `speed: "fast"` returns an error in that case.